A backend developer keeps pasting release notes into his AI assistant because it writes code for an older version of a library. He wonders whether this should factor into which model his team picks.

Joe Tustin, Principal Technologist for Applied AI at Cyera, thinks model knowledge cutoff dates get too little attention. In Anthropic's case study on Cyera, he claimed that "Claude Opus 5 has the most recent training data of any major model." That is Tustin's claim, made at the time of the study. His reasoning matches the developer's problem: when a model already knows about a recent API change or a new library version, you skip the step of explaining it. New information, he said, "is exactly where models get in trouble and trapped," so a recent cutoff "prevents delays, wasted time, and tokens."